**Q: Where do binder-gauntlet scores end up, and where does scoring run on a cluster?**

Step 4 of binder-gauntlet (scoring, pose agreement and clustering), from Anthropic's life-sciences repository, writes `scores/<batch>.csv` for each batch. That file has one row per candidate per predictor, so a candidate refolded by two predictors appears on two rows. The batch files are merged into `designs.csv`.

This is a CPU step and typically takes minutes. On a cluster there are three places to run it: in the utility pod, as a CPU-only job, or locally once the predictors' confidence files have been copied back.